Robotics labs purchase Claude API access through a small broker, whose Python proxy forwards every lab's requests anonymously under one organization. The broker wants each request tied to the lab that made it.

A user profile, Claude Platform's record of an end customer, does that:

```python
profile = client.user_profiles.create(
    name="Example Corp",
    access_type="passthrough",
    external_user_details={"reference_id": "cust-123"},
)
message = client.messages.create(
    model="claude-opus-5-6",
    max_tokens=16000,
    messages=[{"role": "user", "content": "Hello"}],
    user_profile_id=profile.id,
)
```

The first call registers the lab, with `passthrough` because it buys API access. The second sends a message to `claude-opus-5-6` attributed to that lab. In production the create call runs once per lab, not once per researcher, and the returned ID is stored because the call isn't idempotent. On the Claude API, the profile endpoints take a Developer API key or a `workspace:developer` token, from a person or service account with the developer role or higher, and not an Admin API key.